`sessions.create()` in Claude Managed Agents (beta) is not the place for top-level `model`, `system` or `tools` fields. Those three belong to `agents.create()`, which defines the persisted agent config that a session references. When one session needs a different model, system prompt or tool set from the stored agent, the route is an override of the agent configuration for that session, never top-level fields on the session request.